In early February 2025, a developer on a public library's catalog system, written in Java, wanted Claude to suggest subject headings for new books. She had begun writing request and response classes by hand and wondered whether an official client existed and how mature it was.

It did exist. Anthropic's official Java SDK for the Claude API lives at github.com/anthropics/anthropic-sdk-java. It was released in alpha on December 17, 2024, and moved from alpha to beta on January 31, 2025, so the version she found that February was a beta.

The next stage followed on March 31, 2025, when the Java SDK moved from beta to its first stable release. A Java team with the same need can adopt that SDK and stop maintaining its own client classes for the Claude API.